**Q: I manage a small team and I'm curious about the "Delegation" part of the AI Fluency course. What does it actually have you use to make those decisions?**

In "AI Fluency: Framework and foundations" on Claude Academy, Delegation is the first competency named in the 4D framework, ahead of Description, Discernment, and Diligence. The course teaches you to make strategic Delegation decisions using three elements: Problem Awareness, Platform Awareness, and Task Delegation. Note that Task Delegation is just one of the three, so the competency as a whole also draws on the two kinds of awareness, of the problem and of the platform.